**Design note: a model router built on Claude token counts**

*Goal.* A service chooses among Claude models for each incoming prompt and keeps prompts within a target length. Claude's token counting feature suits this job: it determines the tokens in a message before the message is sent, and model routing, prompt length optimization and proactive management of rate limits and costs are its intended uses.

*Decision 1: keep counts per model.* A token count depends on the model. Claude 4.7 and later models, along with Claude Mythos Preview, use a newer tokenizer, under which the same input text yields approximately 30 percent more tokens than on earlier models. The exact increase varies with content and workload shape. The router therefore does not scale an old count by a fixed factor. It recounts each prompt against the candidate model and never reuses a number measured on an earlier model.

*Decision 2: rely on counting for every candidate.* On the Claude API, all active models support token counting, so any active model can join the routing pool there.

*Decision 3: plan for other platforms.* The feature is stable on the Claude API, Amazon Bedrock, Claude Platform on AWS, Claude Models on Google Cloud (both Anthropic managed and Google managed) and Microsoft Foundry. It is also stable on Amazon Bedrock (bedrock-runtime), where it is offered through Amazon Bedrock's `CountTokens` API.

*Data handling.* Token counting is eligible for zero data retention (ZDR), and restrictions apply to Covered Models.